**Q: Which parts of a client's request does srt-proxy strip before it goes upstream? I mostly care about auth headers.**

srt-proxy, the standalone HTTP proxy of Anthropic's Sandbox Runtime, never lets hop-by-hop headers, in any spelling, or request trailers reach the upstream.

Credential headers depend on the verdict from the decider, the separate process that rules on each request. When the decider places a credential, using the `cred` and `credential` fields of an allow verdict, the client's own credential headers are removed first. Those headers are `authorization`, `proxy-authorization`, `cookie` and `x-api-key`, in any spelling. The decider's credential is then added in their place for that one request.